**One sign-in affects every client on the machine**

Other scripts and tools on your computer can start failing while you investigate a Safety Case on Claude Platform, if they use the active CLI profile. That profile now holds a token limited to flagged message reads in the beta Safety Cases API. The cause is the sign-in command `ant auth login --profile flagged-messages --scope flagged_messages:read`. Undo it once the reads are done:

```bash
# You have another profile: log out, then switch back to it
ant auth logout --profile flagged-messages

# You have no other profile
ant auth logout --all
```